`commerce-common` is a pip package in the anthropics/commerce-agents repository, kept in the `commerce-common/` directory and imported under a name with an underscore:

```python
import commerce_common
```

It holds what the shopping agent and the merchant agent have in common: config, fencing, memory, skills, grounding, presentation, the executor frame and events. Role-specific code for each agent lives in separate packages.